At a community radio station, one developer maintains two small tools. The first tags thousands of archived episode blurbs by topic overnight on a tight budget. The second helps producers rework interview questions minutes before going on air, so it must answer quickly and still give thoughtful suggestions.

The Claude API has a model for each need. Claude Haiku 5.5 is the model for fast, cost-effective tasks, which describes the bulk tagging job. Claude Sonnet 5.6 is the model for tasks that need both speed and intelligence, which describes the producers' helper.

The choice is made in the `model` field of each Messages API request:

| Tool | Model | ID |
| --- | --- | --- |
| Archive tagging | Claude Haiku 5.5 | `claude-haiku-5-5` |
| Interview question helper | Claude Sonnet 5.6 | `claude-sonnet-5-6` |